**Say it outright: track progress, work in increments**

Migrating 80 report templates for a property-management tool is a multi-session job. The engineer's prompt to Claude describes the finished result in detail yet says nothing about pacing or record-keeping, and after an interruption he can't tell which templates were converted.

In long-running agent tasks, explicitly ask Claude to keep track of its progress and to focus on incremental work. This matches how Claude's latest models stay oriented over extended sessions: they make steady advances on a few things at a time rather than attempting everything at once.

He adds a direct request:

```text
Work incrementally, converting a few templates at a time.
Keep track of your progress in progress.txt as you go.
```

A freeform text file such as `progress.txt` works well for those general notes, and it gives both the engineer and the next session a place to resume from.